**Q: If I ask Claude for a sales report through Anthropic's Small Business plugin, do I just get a spreadsheet back?**

No, the spreadsheet comes second. The plugin's report-builder skill, in the anthropics/knowledge-work-plugins repository, tells Claude to always deliver two artifacts in a fixed order. The chat summary comes first and follows the structure in `reference/output_template.md`. The XLSX workbook follows it.

The summary is supposed to open with what changed and what it means, and the skill warns against leading with a table dump. Its reasoning is that an owner who asks for a report wants a decision, not a spreadsheet. In the skill's words, "The summary is the product; the workbook is the appendix."